**Q: I assumed deep mode in Anthropic's math-olympiad skill just spins up a bigger swarm of solvers and brute-forces the problem. Is that right?**

No. Deep mode, the skill's fallback after its tight-budget workflow abstains, is a single focused agent with unlimited time. It may do targeted computation: modular arithmetic checks, small-case enumeration and symbolic verification of identities. Exploratory brute force and unbounded recursion are ruled out. The agent also doesn't begin from a blank page, because its starting point is the reason for the abstention. If the verifiers found a specific gap in a proof, it starts at that gap. If the solvers never claimed a complete proof, it starts from whatever they partially proved.